**Placing Zoom participants in other scenes**

A developer may want to layer meeting participants over other content, put them in a 3D virtual environment, swap their backgrounds for custom scenes, or strip backgrounds with no physical green screen in the room. The Zoom plugin's guide to raw video capture calls these video compositing, mixed reality, custom virtual backgrounds and a green screen alternative. All four are listed there as applications of one Zoom Windows Meeting SDK feature, alpha channel mode, which supplies a background-removal mask and requires the meeting host to hold a raw streaming token.